A developer who shortens a long conversation and wants Claude's reasoning in the most recent turns to stay usable should let the Claude API produce the summary through compaction, a beta feature enabled with the `compact-2026-09-04` header. Summarizing in client code costs that reasoning on models with preserved thinking, Claude Fable 5.1 among them. The retained thinking blocks originally followed messages that are now gone, replaced by text the API didn't write. The mechanism that rejects them is called the prefix check, which compares returned thinking with the conversation it came from.